**Last night's `ant apply` job created two of our five new agents and then errored out. What happens to the record of those two, and how should the workflow handle it?**

A partial apply still records what it created in `claude-lock.json`, the lockfile in which `ant apply` stores the ID of each Claude API resource it manages. The two agents are in the job's copy of that file. The job should commit the updated lockfile to your default branch at the end, whether or not the apply step succeeded. If it doesn't, the next run lacks those IDs.

In GitHub Actions, mark the commit step so it runs after a failure too:

```yaml
- name: Commit the lockfile
  if: always() # a partial apply still records what it created
```